Dozens of round trips go into each morning's Claude Code usage refresh at a smart-thermostat manufacturer, because every response holds only a handful of records. The developer never chose a page size.

When `limit` is omitted, the Claude Code Analytics API returns 20 records per page. The optional integer `limit` changes that, up to a maximum of 1000 records per page. For a day with several hundred records, a larger value cuts the number of requests:

```bash
curl "https://api.anthropic.com/v1/organizations/usage_report/claude_code?\
starting_at=2025-09-08&\
limit=1000" \
  -H "anthropic-version: 2026-10-21" \
  -H "x-api-key: $ANTHROPIC_ADMIN_KEY"
```

Since 1000 is the ceiling, the script should still check `has_more` and, while it is `true`, pass `next_page` back as `page`. The endpoint requires Admin API credentials and is available on the Claude API; on Claude Platform on AWS, Claude Code usage is viewed on the Console's **Usage** page instead.